**Let the script write the names**

An empty database is what a self-hosted Claude Managed Agents stack on Docker Compose comes up with if `.env` holds a wrong volume name, or just `CMA_PG_USER` without the rest. Typing names in yourself during an upgrade therefore has one permitted case: the script's own error requested them, and they go in the old `.env`. Otherwise, answer `required variable CMA_PG_USER is missing a value` by rerunning the tool that records database and volume names, `keep-names.sh`.